**Four mistaken beliefs about Security posture results**

The Compliance API endpoint `GET /v1/compliance/organizations/{organization_id}/security_posture` returns an organization's security controls with their results. A control can carry an attestation, a person's recorded statement about it, such as an accepted risk. These four assumptions lead to wrong reports.

**"The response is a complete, stored inventory of controls."** It has an entry for most of the organization's security controls, which may not be all of them. The controls are evaluated when the request is made, and the top-level `evaluated_at` field (RFC 3339, UTC) gives that one moment for every control.

**"If `attestation` holds an object, the attestation counts."** The response also shows attestations that are not in effect. A control such as `oauth_conditional_access` can come back with an attestation whose `state` is `review_due` while `status` and `rating` both read `not_attested`. The object's fields are `state`, `attested_at`, `comment`, and `attested_by`, and `state` is the one that tells whether it is in effect.

**"If `attestation` is `null`, nobody attested."** The response leaves some attestations out, so `null` proves nothing of the kind. Whenever `status` is `descriptive`, `not_applicable`, or `not_evaluated`, the field is `null` regardless.

**"Testing `current_value == "On"` is a safe check."** Both `current_value` and `desired_state` are English display text that can be reworded. For comparisons in code, look up the control's `setting_name` in the effective settings of the same organization. Expect that the lookup sometimes returns nothing, that one `setting_name` can serve two controls, and that `setting_name` is `null` for a control that reads no such entry.